**Ask before unlinking a connected profile**

Billing for a customer stops when their user profile is unlinked in Claude Platform OAuth linked billing, a beta feature. So when a profile turns out to be tied to another Claude organization, find out what the customer wants; the cause may simply be an account that can't approve there. A customer who is moving goes through the move-to-another-organization procedure. One who is staying keeps the connection, with any needed approval given on that profile by an Admin or Billing role holder in the linked organization. This covers `user_profile_already_linked` with `This user profile already has an active connection`.